# From Build to Close: Steps 4 to 7 of the k12-check-for-understanding Skill

Anthropic's k12-teacher-skills repository includes k12-check-for-understanding, a skill that has Claude produce a Check for Understanding (CFU): a few formative math items for students plus a teacher guide for reading the responses. After the teacher confirms the learning component, meaning the single idea within a standard that the check will probe, the work runs in this order.

**Step 4, Build the check.** Claude follows the build section of the subject file, which for math is `references/math.md`. That covers coherence-map analysis, documented errors prioritized against the confirmed component, the misconception-to-stem map, item design by rigor, and teacher-facing notes.

**Step 5, Output.** This happens in the same turn that Step 4 finishes. Claude first reads all of `references/output.md`, then checks whether its artifact tool can create an artifact from a published type. When Slides appears in the type list, it reads `rendering/claude-artifact.md` and builds the check that way. Without Slides, or without such a tool, both files go to `$OUTPUT_DIR`.

**Step 6, Verify.** Verification waits until both files exist. `references/verification.md` stays closed during Steps 4 and 5, because the skill treats it as a gate on the written artifact and not as build guidance. Opened early, the skill warns, it becomes a checklist ticked against what Claude meant to write.

**Step 7, Close.** Claude asks whether the check is what the teacher needs and proposes no more than two specific changes drawn from that check, such as a different rigor level, a second item on the same component, or a constructed-response version. A generic "let me know if you want changes" is ruled out. If the teacher accepts an offer, Claude makes the change, rewrites both files, and asks again.